A single Messages API request can have its prompt and response go unretained by Anthropic while related data is still stored by a Claude Platform feature. A code execution container is one such case, and Files API uploads, Claude Managed Agents sessions and Batch API results are further examples of data that features keep for their own use. This split describes a workspace on Enterprise Frontier Safeguards (EFS, in beta): Messages API traffic to any model is covered, and feature-stored data is not.